The Early Reachability Audit, stage 2 of the Claude Security plugin's attack-surface-analysis pipeline, lists situations in which Claude should pause and ask the user. One concerns incomplete traces, a trace being the recorded proof that a code path is reachable from an entry point. Claude is told to pause when a trace cannot be completed but the item would rank high on exposure and complexity.